A backend engineer is writing the program that scores tests for a merchant agent at a clothing brand. She needs to know which checks require a model's judgment and what data the other checks read.

The `commerce-evals` skill (commerce-builder plugin, anthropics/commerce-agents) draws the line at one key. Every key in a case's `expected` object except `rubric` is a code grader. Code graders read the events a turn yields, and the skill points to `commerce_common/streaming.py` for them:

- `tool_call` names and arguments
- `tool_result` with `status` `blocked` and the gate in `reason`
- `ui` component names
- the last `cart_update` or `change_update`
- the reply text

Her scorer therefore handles keys such as `calls_tool`, `no_applied_changes`, and `reply_includes` in code, and sends only `rubric` to a judge.